**Q: My understanding is that in the `k12-lesson-differentiation` skill, the Learning Commons Knowledge Graph lookup isn't optional once the connector is hooked up. Is that right?**

Yes. The `k12-lesson-differentiation` skill, from Anthropic's anthropics/k12-teacher-skills repository, tells Claude that calling the Learning Commons Knowledge Graph (KG) is mandatory when the connector is connected. Its wording is: "Calling the KG when connected is mandatory; not calling it is a critical failure." The Mathematics and ELA call sequences both repeat the point and add the timing, which is that the calls come before drafting.

The requirement depends on the connection. When the connector isn't available, the skill skips its file of KG call sequences and follows the fallback in SKILL.md Step 2.